**Q: My understanding is that the Claude Code Base Action's sample script prefers the final result and only looks at assistant messages as a backup. Have I got that right?**

You have. The README's PR review script parses the execution log (the JSON file named by the `execution_file` output) into `executionLog` and walks it from the end, stopping at the last `result` event with a string `result`:

```js
for (let i = executionLog.length - 1; i >= 0; i--) {
  const entry = executionLog[i];
  if (entry?.type === 'result' && typeof entry.result === 'string') {
    review = entry.result;
    break;
  }
}
```

If no result event was written, a second backward pass goes through the `assistant` events. It takes the last one that contains text and joins its text blocks with newlines.